**`client.beta.environments.create` for a self-hosted environment**

In the Python SDK, `client.beta.environments.create` makes a Claude Managed Agents (beta) environment, and `config={"type": "self_hosted"}` makes it one whose tool calls run on your infrastructure.

```python
client = anthropic.Anthropic()

environment = client.beta.environments.create(
    name="self-hosted", config={"type": "self_hosted"}
)
print(environment.id)
```

The Claude Console offers the same result. Go to the Environments page at `platform.claude.com/environments`, click **Create environment**, and select **Self-hosted** under **Hosting**.